Data that Anthropic's safeguards systems retain for a Claude API Workspace can land in the organization's External Storage, shown as type `external` with an `external_storage_id` that names it. It can instead stay out of External Storage, shown as type `internal`, in which case Anthropic's storage receives it, or the provider's storage on a cloud provider's platform. The reported value can run ahead of reality, since a recently changed setting might not be in effect yet. The field is `safeguards_storage`, within the `inference_data_privacy` object that the beta Create Workspace endpoint returns under the `anthropic-beta` value `efs-2026-10-01`.